A new hire in a construction company's finance team keeps interrupting colleagues with questions about who approves what and how the company does things. She would rather ask Claude, which her employer provides as Claude Desktop on 3P, the app's third-party mode.

The place to ask is **Ask your org**. In that project, Claude answers questions about the organization, working as it does in claude.ai's project of the same name. The answers come from the connectors that the user has on.

That dependence matters in practice. Before she asks about expense approvals, she should check that the connectors holding that information are switched on for her, because those are what Claude draws on in Ask your org.